A dynamic workflow run in a Claude Managed Agents (beta) session finishes as completed, stopped or failed with an error, and a client learns which from the `result` field, a union distinguished by `type`. The forms are `{"type": "completed"}`, `{"type": "stopped"}` and `{"type": "error", "error": {"type": ..., "message": ...}}`, and the set of types can grow. This field arrives beside `workflow_run_id` on `workflow_run.status_ended`, after which the run sends no further status event.